Continuing a Claude Code session that began under a different account or organization gives the current account that session's history, and the history includes the contents of files Claude read. Claude Code has a "This session belongs to another account" dialog for this case. To suppress the dialog on v2.1.337 or later, set `CLAUDE_CODE_DISABLE_ACCOUNT_DIALOG` to `1`. Project settings and local settings are the wrong place for it, because the variable is ignored there.

```powershell
$env:CLAUDE_CODE_DISABLE_ACCOUNT_DIALOG = "1"
claude
```